An empty `properties` map is valid in a Claude structured outputs schema, and so is an object that omits `properties` altogether. The Claude API takes either form without reporting an error. Acceptance does not make the object useful, though. Since `additionalProperties` must be `false` and no keys are listed, `{}` is the only value Claude can produce for it. With the schema below, `metadata` is always an empty object.

```json
{
  "type": "object",
  "properties": {
    "metadata": {
      "type": "object",
      "properties": {},
      "additionalProperties": false
    }
  },
  "required": ["metadata"],
  "additionalProperties": false
}
```